A regional logistics firm has outgrown its old systems, and Priyamvada, the procurement manager, must pick a replacement. She has no written list of needs, too many candidate suppliers and a contract discussion ahead.

Technology sourcing, or help with choosing a technology, is one of the two functions of the IDC Quanta plugin for Claude. Its marketplace listing names four kinds of help: requirements, a scored vendor shortlist, an RFP (request for proposal) and negotiation preparation. Each matches part of her problem. Requirements cover what the firm needs, the scored shortlist addresses the crowd of suppliers, the RFP is the document for soliciting proposals, and negotiation preparation serves the contract talks.

The listing says IDC Quanta is grounded in live IDC data with cited sources. Priyamvada's firm must have an IDC subscription, since the plugin requires one.